**Making a memo look ready for co-counsel**

When a discovery memo will go to co-counsel, its appearance matters along with its analysis. The way to shape that appearance is to describe it in the request itself. A lawyer can ask Claude for elegant typography, tight spacing and muted color in place of Claude's default look, and can state that the formatting should suit a document shared with co-counsel.